The `of(String)` factory exists on every enum-like class in the Anthropic Java SDK and accepts any string. It covers values that the installed SDK version does not contain yet, such as a Claude model or a beta header released after that version.

```java
import com.anthropic.models.beta.AnthropicBeta;
import com.anthropic.models.messages.Model;

Model model = Model.of("some-new-model");
AnthropicBeta beta = AnthropicBeta.of("some-new-beta-2026-01-01");
```

Where a typed constant already exists, it is the better choice, since it brings auto-complete and deprecation warnings.